**Two endpoints behind `video_mgmt:update:channel`**

One pair of Zoom granular OAuth scopes, `video_mgmt:update:channel` and its admin form `video_mgmt:update:channel:admin`, is listed against two different endpoints. The first is "Update channel". The second is "Channel actions", which reuses that update pair instead of having a dedicated scope. Both are Zoom Video Management channel endpoints, and the shared mapping appears in `granular-scopes.md`, part of the Zoom plugin's oauth skill in the anthropics/knowledge-work-plugins repository.